# Closing a Claude artifact from the keyboard

To shut an artifact opened from a Claude conversation and get back to the spot you opened it from, or to the message box, focus must be on the artifact panel itself. From there, one press of Escape closes it. If the panel stays open, check whether focus is on a header button, because the key press then goes to that button. An artifact opened on its own page from the Artifacts tab has no such panel to close.